**Adding, reading and changing an organization plugin in TypeScript**

Adding a new plugin to an organization, fetching an existing one and changing it all end with the same result type in the Anthropic TypeScript SDK: a `Plugin`. A new plugin is made with POST /v1/organizations/plugins. An existing plugin lives at /v1/organizations/plugins/{plugin_id}, where GET reads it and POST modifies it. The matching SDK methods are `create`, `retrieve` and `update` on `client.organization.plugins`, and the last two take the plugin ID before their params object.

```ts
const created = await client.organization.plugins.create({ ...params });
const fetched = await client.organization.plugins.retrieve(pluginID, { ...params });
const changed = await client.organization.plugins.update(pluginID, { ...params });
```